Tool calls in a self-hosted Claude Managed Agents session (beta) served by the SDK's `EnvironmentWorker` execute one after another unless you raise a limit that starts at 1. Before raising it, confirm that your tools tolerate concurrent calls, since a higher number allows different threads of the session to have calls running together. Having no limit at all is expressed as `-1` in Go, `null` in TypeScript and `None` in Python. The setting is named `max_concurrent_calls` in Python, `maxConcurrentCalls` in TypeScript and `MaxConcurrentCalls` in Go.